**Decision guide: when numbers in TRES Finance look wrong**

The `tres-report-advisor` skill, part of the TRES Finance plugin for Claude Code, picks a report according to the symptom.

**If two balances disagree, identify which two.**
- *The UI against a report:* Asset Balances (`RAW_BALANCES`) is the source of truth for current balances.
- *On-chain against book:* open Ledger Reconciliation and go to its Historical Token/Fiat Reconciliation tabs.
- *Current against previous:* read the Previous Amount/Fiat columns of Balance Trends (`BALANCE_TRENDS`).
- *Cost basis against quantity:* inspect individual lots in Cost Basis Stack Per Wallet. The cost basis stack may differ from the current balance.

**If a price seems off,** generate Asset Fiat Values (`DAILY_ASSET_PRICING`) and review the asset's hourly prices on the day in question. A Price Source of "manual" indicates that someone overrode the price.

**If the ERP (enterprise resource planning) sync is the problem,** timing decides. Before syncing, ERP Pre-Sync (`PRE_SYNC_JOURNAL`) previews journal entries and helps locate misconfigured transactions. Afterwards, ERP Post-Sync (`POST_SYNC_JOURNAL`) provides the audit trail for verifying what actually went to the ERP and checking for failed syncs.

**If a past-date balance export comes back without data,** check which report was used. Asset Balances - Archives (`ARCHIVED_BALANCES`) draws on actual commit snapshots, the exact data collected at the time, and has nothing when no commit exists for that date. Asset Balances with Time Capsule (`HISTORICAL_BALANCE`) reconstructs balances at any past date without a prior commit, and the skill rates it best for most users.